**Is there anything in the Claude marketplace for handling support tickets? Someone on my team mentioned Unthread, but I haven't looked it up yet.**

Yes, Unthread has a listing in the plugins section of the Claude marketplace, at claude.com/marketplace/plugins/unthread. The tagline on that page is "Manage and automate your support tickets". You can add the plugin to Claude from the listing itself, using the "Add to Claude" link, which opens in a new tab. The same page gives a short description of what Unthread does inside Claude and lists the six tools that the plugin provides, so it is the place to start if you want to see whether it fits your helpdesk work.